Counting sessions by counting "started" webhooks gives inflated numbers in Claude Managed Agents. A session that runs, waits for input and then runs again has entered `running` twice, and each entry is a separate event of type `session.status_run_started`. Transient errors have their own notice: when one occurs, the session retries automatically, and the endpoint is told through `session.status_rescheduled`. Since events carry no ordering guarantee, fetch the session for its present state.